A university's IT team runs a Slack Enterprise Grid with a workspace for each department, around 350 in all. A developer is writing an inventory script that expects to find a Claude record for every department once the Grid is connected.

That expectation needs adjusting. In the Claude Tag API (beta, Claude Enterprise organizations only), a workspace is "set up" when Claude Tag holds a settings record for it, which gives it an ID and a place in the API's lists. A single workspace is set up when an organization owner connects it. Connecting an Enterprise Grid sets up as many as 200 of its workspaces, and this happens shortly afterward rather than at once.

The script should allow some time after the connection before it takes inventory, and it shouldn't count on all 350 departments appearing from the connection alone.